The `ant` CLI and the admin CLI, `cma-server-admin`, use the same credential in self-hosted Claude Managed Agents: the server API key. The `ant` CLI is one way to reach your server's API, and the admin CLI creates environments and their environment keys. Your applications hold that key as well, and for all three holders it authenticates requests to your server.